# Modeling link status in a Linked billing back end

An app that uses Linked billing (Claude Platform OAuth, beta, on the Claude API) bills requests to customers' Claude organizations. Its stored "linked" flag can go stale, so it helps to sort the seven ways a connection ends by who causes them.

| Cause | Event | Customer emailed? |
| --- | --- | --- |
| Customer | Unlinks the app | Yes |
| Customer | Approves again with other scopes; a new connection replaces the old, and the customer stays linked | No |
| Back end | Ends the connection through the API | Yes |
| Back end | Reuses a refresh token more than 30 seconds after its first use | No |
| Developer's team | An Admin unlinks the customer in the Console | No |
| Developer's team | Removes the approving test user from **Test users** | No |
| Developer's team | Deletes the app, ending all connections | No |

Three design rules follow.

**Check on a schedule.** A customer's unlink sends the developer no webhook event and no email, so the back end decides how often to verify that each customer is still linked.

**Track refresh token use.** A token sent again after the 30-second window costs the customer their connection.

**Treat two errors as signals.** While the app exists and no replacement connection is in place, billed requests typically fail within about 10 seconds with `user_profile_billing_not_authorized`. Requests that use the old access token can return `401 authentication_error` instead. The profile then reads **Unlinked** on the User profiles page and can be linked again.

Because Anthropic doesn't guarantee email delivery, the product sends its own notice whenever it unlinks someone.